Python, PyTorch and Rust are the three open source projects cited by name as inspiration for the formal governance of the Model Context Protocol (MCP). They were described as successful projects, and the governance model proposed for MCP drew on projects like them. The citation appears in the rationale of "Model Context Protocol Governance", the Specification Enhancement Proposal numbered SEP-932 and created on 2025-07-08, which is now preserved as a historical record.